A successful Bash command run by Claude, or a file that Claude creates or edits, is what turns a chat in Chat and Cowork unified into a counted session under the rule announced on Nov 20, 2026. The first such action on a given UTC day starts the session, and the end of that same UTC day closes it. This daily test is the new session-counting rule of the Claude Enterprise Analytics API, which Anthropic is rolling out gradually.